# Anatomy of a Multi-Skill Messages API Request, Field by Field

Agent Skills are organized folders of instructions, scripts and resources that extend Claude's capabilities. The Python SDK request below gives `claude-opus-5-6` three of them at once.

```python
import anthropic

client = anthropic.Anthropic()

response = client.messages.create(
    model="claude-opus-5-6",
    max_tokens=4096,
    container={
        "skills": [
            {"type": "anthropic", "skill_id": "xlsx", "version": "latest"},
            {"type": "anthropic", "skill_id": "pptx", "version": "latest"},
            {
                "type": "custom",
                "skill_id": "skill_01AbCdEfGhIjKlMnOpQrStUv",
                "version": "latest",
            },
        ]
    },
    messages=[
        {"role": "user", "content": "Analyze sales data and create a presentation"}
    ],
    tools=[{"type": "code_execution_20250825", "name": "code_execution"}],
)
```

**`container.skills`** is a single array that holds both kinds of Skill. The prompt calls for analysis and slides, and one `client.messages.create` call carries every Skill involved, so no separate request is needed for each.

**`type`** states where an entry comes from. The value `"anthropic"` marks a pre-built Skill that Anthropic manages, and `"custom"` marks one uploaded to your workspace.

**`skill_id`** takes a short word such as `xlsx` or `pptx` for pre-built Skills. Custom Skills use longer IDs like `skill_01AbCdEfGhIjKlMnOpQrStUv`.

**`version`** is optional, and every entry here sets it to `"latest"`.

**`tools`** includes the code execution tool, `code_execution_20250825`, which both kinds of Skill require.

Two management calls help fill in the array. When you don't know which Skills exist, `client.skills.list()` enumerates all those available to the workspace, pre-built and custom alike. When you already hold an ID and want to confirm what it points to, fetch that one Skill:

```python
skill = client.skills.retrieve(skill_id="skill_01AbCdEfGhIjKlMnOpQrStUv")
print(skill.display_name, skill.latest_version_id, skill.created_at)
```